With AWS credentials (an access key ID, a secret access key and a session token) and a workspace ID, an organization can rename External Storage through Claude Platform on AWS:

```bash
curl https://aws-external-anthropic.$AWS_REGION.api.aws/v1/organizations/external_storage/$EXTERNAL_STORAGE_ID \
    --aws-sigv4 "aws:amz:$AWS_REGION:aws-external-anthropic" \
    --user "$AWS_ACCESS_KEY_ID:$AWS_SECRET_ACCESS_KEY" \
    -H "x-amz-security-token: $AWS_SESSION_TOKEN" \
    -H "anthropic-workspace-id: $ANTHROPIC_AWS_WORKSPACE_ID" \
    -H 'anthropic-version: 2026-10-21' \
    -H 'anthropic-beta: efs-2026-10-01' \
    -H 'Content-Type: application/json' \
    -d '{"display_name": "x"}'
```

The key pair goes to `--user`, `--aws-sigv4` signs the request, and the token and workspace ID are headers. This is the AWS form of the beta Update External Storage endpoint.